**I've set up plenty of MCP servers before. For the `pdf-viewer` plugin, I assume I have to install the server package by hand first?**

No, it's auto-installed. The PDF Viewer plugin in Anthropic's knowledge-work-plugins repository on GitHub uses this MCP (Model Context Protocol) server as its PDF viewer and annotator:

```
@modelcontextprotocol/server-pdf
```

It runs over local stdio, meaning that it communicates through standard input and output on your machine, and it is started via `npx`. You don't have a separate manual installation step for the package. You do need Node.js 18 or later on the computer, which the plugin lists as a requirement.